**How to shape what users see when they open the Claude Office add-in**

Three manifest keys decide how the Claude Office add-in greets a user: whether a connection form appears, whether Claude.ai sign-in stays reachable, and which models the picker offers. Pass them as `key=value` arguments when generating the manifest with the claude-for-msft-365-install plugin.

1. **Decide whether to show the connection form.** If every field for a provider is set, the default is that users skip the form and land straight in chat. To show them the form first, prefilled and needing one click, add `auto_connect=0`.

2. **Decide whether to keep the Back button.** As soon as any enterprise config key is present, users land on the enterprise connection screen and the **Back** button to Claude.ai sign-in is hidden. That is the default, `allow_1p=0`. Add `allow_1p=1` to keep the button.

3. **Decide which models to list.** Leaving `available_models` unset or empty leaves the picker unchanged. Once it is set, the picker shows exactly the listed models, in the listed order, and nothing else. The key replaces the retired `disabled_models` / `additional_models` pair. Since it is an override, list every backend model that users should keep, not just the additions or removals.

4. **Pick a format for the model list.** Use comma-separated ids, or, when picker labels matter, a JSON array of ids and/or `{id, label}` objects:

```bash
# comma-separated ids
available_models='claude-opus-4-8,claude-sonnet-5'

# JSON, when picker labels matter — an array of ids and/or {id, label} objects
available_models='[{"id":"claude-opus-4-8","label":"Opus 4.8"},"claude-sonnet-5"]'
```